An event should not be marked delivered before anyone knows whether handling it succeeded. That is the risk when Anthropic sends a duplicate webhook while the first attempt is in progress: acknowledging the duplicate would close the event with its outcome still undecided. The Slack × Claude Managed Agents bridge in anthropics/claude-quickstarts avoids this by withholding the 204 acknowledgement from in-flight duplicates and answering them with HTTP 503 instead.